**What type annotation goes on the `messages` list for the beta tool runner in Anthropic's Python SDK?**

Use `list[BetaMessageParam]`, importing `BetaMessageParam` from `anthropic.types.beta`. The Claude Cookbook tutorial on automatic context compaction (November 24, 2025) declares its starting conversation with that type, and its one entry is a plain dictionary with `role` and `content` keys:

```python
from anthropic.types.beta import BetaMessageParam

messages: list[BetaMessageParam] = [
    {"role": "user", "content": "Begin by fetching the first ticket."}
]
```

You then pass the list as `messages=messages` to `client.beta.messages.tool_runner(...)`, the beta method that runs Claude's tool-use loop. The tutorial lists Python 3.11 or higher and Anthropic SDK 0.74.1 or later as prerequisites.